Someone who wants Claude to search their Google Drive files, send a Slack message or open a new issue in Linear needs a way for Claude to reach those services. The feature that provides it is called a connector. Access is not limited to reading: once the link is made, Claude may also be able to change data in the service, within whatever the person's account is permitted to do there. A service that isn't trusted, or isn't needed for the work at hand, should be left unconnected.